**Up to 1,000 Sentry issues affected by an unfiltered request**

Up to 1,000 unresolved Sentry issues are changed or deleted when a bulk request carries neither an `id` list nor a `query`. Sending `query=` with nothing after it widens the match to resolved issues as well. A selection is made by repeating `id` or by giving a search such as `is:ignored`, and the update body is the one used for a single-issue PUT. This warning comes from the `sentry-api` skill reference in Anthropic's claude-tag-plugins repository and concerns the bulk endpoint:

```
PUT    /api/0/organizations/{org}/issues/?id=1&id=2
DELETE /api/0/organizations/{org}/issues/?query=is:ignored
```